Margit manages Macs for an engineering consultancy that has long used standard Claude Desktop with a device policy. One team is moving to Claude Desktop on third-party (3P). She asks whether the policy needs a new location and whether her existing keys will keep applying to that team.

The location stays. Claude Desktop on 3P reads the same managed-configuration sources as standard Claude Desktop, which on macOS includes the machine profile at `/Library/Managed Preferences/com.anthropic.claudefordesktop.plist`.

The keys are another matter. Claude Desktop on 3P ignores keys that are scoped to standard deployments, so those entries in her policy have no effect for the team that moves. The exception is `forceLoginOrgUUID`, which the 3P app doesn't ignore. Margit goes through her policy, notes which keys are scoped to standard deployments, and treats `forceLoginOrgUUID` as still relevant on the team's devices.